Priya writes long replies to Claude in her terminal text editor, and she keeps flipping back to the Claude Code window to reread the question she is answering. She has started pasting Claude's answer into a scratch file beside her draft.

Claude Code can put that answer in front of her. Pressing `Ctrl+G` opens the prompt she is typing in her external editor. By default the buffer holds only that prompt, because the Boolean global config key `externalEditorContext` defaults to `false`. Setting it to `true` makes the buffer start with Claude's previous response as `#` comment lines, so she can read it while writing. Claude Code strips those lines when she saves.

The key goes in `~/.claude.json`, and Claude Code ignores it in `settings.json`:

```json
{
  "externalEditorContext": true
}
```